**A colleague told me the Code with Claude session on composing multi-agent systems with skills and MCP is a lecture where you watch slides, and any hands-on part has you build an agent from scratch. Right?**

No on both counts, according to the session's description. The format is learning by doing, and you start from existing code: participants inherit a 402-line inventory agent. They decompose it live on Claude Managed Agents, deciding whether each piece of logic belongs in a tool, a skill, or a subagent. After every change they run evals, tests of the agent's behavior, to "see what flips." That cycle of changing and evaluating is how the session teaches its decision framework.